Priya, a cloud administrator for a transit authority, is sure she approved everything for the whole tenant last week. Yet planners who link their Microsoft accounts to Claude Desktop see a Microsoft consent prompt, and one of them got `AADSTS65001`.

With the Microsoft 365 connector in Claude for Government, both symptoms share two possible causes. Either the Microsoft Graph permissions have not been approved for the tenant, or the connector requests a permission that is not listed under the app registration's **API permissions**. In the second case, **Grant admin consent** never covered it.

Priya opens the Config page and notes every permission selected under **Access** on the **Microsoft 365** card. She confirms that each one, plus `User.Read` and `offline_access`, appears under **API permissions** in Entra. After adding any that are missing, she selects **Grant admin consent**.